**What the value 3600 means in a Claude sign-in response**

An app that exchanges a code for tokens through signing in with Claude (a Beta Service) sees the number `3600` in the reply. That is one hour in seconds, the lifetime of the access token, and the field carrying it is `expires_in`. The credential it describes sits in `access_token`, with its type, `Bearer`, given in `token_type`. To see which permissions the app actually received, read `scope`. Anyone looking for the person's details should skip the access token, which sign-in doesn't use, and open the ID token.